Downstream users, meaning the customers of a platform's customer who serves Claude to others, are handled as a single group: one customer without Enterprise Frontier Safeguards (EFS). Whether EFS could cover them is a question for the platform's Anthropic account team. The platform routes their traffic to the workspace that has no EFS and keeps a record distinguishing it from the customer's internal traffic. The tool for that separation is a second user profile, distinct from the one used for internal requests.